Dana manages software for a regional furniture distributor whose staff spend their days in Microsoft's office tools. A colleague asked her whether the company would need a separate product to try Anthropic's AI models, or whether they had arrived inside the assistant the company already paid for.

They had arrived there. On September 24, 2025, Microsoft announced that Claude models were available in Microsoft 365 Copilot. Anthropic, the company that makes Claude, said the move brought Claude to millions of enterprise users through Microsoft's productivity platform. For Dana, this meant Claude could be reached from within Microsoft 365 Copilot itself. The launch began in two places, Microsoft's Researcher agent and Copilot Studio, and customers had to opt in. An organization's admin could enable access to Anthropic models in the Microsoft 365 admin center.